The NCR contract in Anthropic's claude-for-manufacturing plugin asks that a nonconformance report (NCR) describe what was found as the observed condition, measured where possible. Its own example contrasts two wordings: "Hole diameter 0.512 in" is what the report should say, and "hole too big" is what it should not say. This is the first of four questions that the contract requires every NCR to answer.